**For my token dashboard I add input tokens, cache read and cache write from the Anthropic SDK's OpenTelemetry spans. The totals look too high. What am I doing wrong?**

You're counting cached tokens twice. On these spans, `gen_ai.usage.input_tokens` is already a sum of three values from the Message object:

```
usage.input_tokens + cache_read_input_tokens + cache_creation_input_tokens
```

It therefore includes the cache attributes, and you must not add them again. Those attributes are `gen_ai.usage.cache_read.input_tokens`, `gen_ai.usage.cache_write.input_tokens`, `anthropic.usage.cache_creation.ephemeral_5m_input_tokens` and `anthropic.usage.cache_creation.ephemeral_1h_input_tokens`.

Output has the same trap. Reasoning (thinking) tokens, reported in `gen_ai.usage.reasoning.output_tokens`, are already part of `gen_ai.usage.output_tokens`. The SDK's tracing is in beta, so these names can change between versions.